An engineering manager worries that developers' experiments with a coding agent could disturb the copy that the rest of the team relies on. The AWS CDK stack in anthropics/riv2025-long-horizon-coding-agent-demo, the archived AWS re:Invent 2025 demo, can be deployed as separate stacks for dev, staging and prod by passing `-c environment=...`. Its infrastructure README shows all three:

```bash
cdk deploy -c environment=dev
cdk deploy -c environment=staging -c cpu=2048 -c memory=8192
cdk deploy -c environment=prod -c cpu=4096 -c memory=16384
```

Each environment gets its own ECS cluster, its own EFS filesystem, its own log groups and isolated resources, so containers, stored files and logs are kept apart. The `cpu` and `memory` values let him size each one differently. The repository is unmaintained reference code, which he should weigh before using the `prod` setting for real workloads.